**What "AI slop" means in frontend work**

"AI slop" is the phrase users apply to the generic look of an interface that a model produced from default patterns. It can appear when a model is asked to build a front end and receives no guidance on design. The risk applies even to Claude Opus 4.5 and Claude Opus 4.6, two models capable of strong frontend design and of complex web applications meant for real-world use. The remedy is guidance, for example a system prompt that asks for distinctive, creative design.